**Reverting files or branching a chat with Claude Code in VS Code**

In the Claude Code VS Code extension, going back starts in the chat panel: hover over a message and click its rewind button. For a new conversation branch at that message with your file changes kept, pick **Fork session from here**. For a new branch with files also returned to their state before the message, pick **Fork session and rewind code**. To return the files while every message stays in place, subject to the limitations of checkpointing (Claude Code's tracking of Claude's file edits), pick **Rewind code to here**.